**Q: Since Claude Desktop sessions run on Claude Code, should I expect all of Claude Code's experimental betas to hit my gateway once tool search is on?**

No. On most LLM gateway deployments, Claude Desktop on 3P (third-party deployments) turns off Claude Code's experimental beta features other than MCP tool search, the feature that loads MCP tool schemas on demand.

Two exceptions can still reach your gateway. One is the provider's Auto mode review. The other is the per-turn control and thinking values in the `anthropic-beta` header: `per-turn-control-2026-07-01` from Claude Desktop 19.28495.1, and possibly `thinking-token-count-2026-05-13` and `thinking-display-updates-2026-08-18` from 20.24353.0. Sessions on newer models such as Claude Sonnet 5.5 send those values unless `toolSearchEnabled` is `false`.